Readers of an interactive fiction app complain that long chapters stop mid-sentence, always at about the half-minute mark, although text was flowing steadily until then. The Java backend streams Claude's output, and months ago someone added `.timeout(Duration.ofSeconds(30))` to guard against slow calls.

That setting is the cause. In the Anthropic Java SDK, a `timeout` for the whole request also ends any stream that runs longer than the given duration, whether or not data is still arriving. Thirty seconds is a cap on the chapter's entire delivery.

If the aim is only to catch stalls, a read limit fits better. A started stream already fails after 5 minutes with no data, and passing `Timeout.builder().read(Duration.ofMinutes(15)).build()` as the streaming request's `timeout` adjusts that silence limit. Otherwise the whole-request duration needs to exceed the longest chapter's streaming time.